For a seed company's field-trial report generator, the plan was a timer that asks every few seconds whether the agent has news. Claude Managed Agents (beta) offers a session event stream, and the Python SDK exposes it as a context manager. Enter it with `with`, send the request, iterate with `for event in stream:` and dispatch on `match event.type`.

```python
with client.beta.sessions.events.stream(session.id) as stream:
    client.beta.sessions.events.send(
        session.id,
        events=[{"type": "user.message", "content": [{"type": "text", "text": task}]}],
    )
    for event in stream:
        match event.type:
            case "workflow_run.status_ended":
                print(event.workflow_run_id, event.result.type)
            case "session.status_terminated":
                break
```

This excerpt shows the shape only. A full loop for dynamic workflows, where the agent starts runs for many-piece work, also tracks open runs and stops at a `session.status_idle` with `end_turn` when none is open.